**Q: What's a quick smoke test for parallel tool calls with the Anthropic Python SDK?**

Ask something that benefits from several tools, then count the `tool_use` blocks (Claude's tool calls) in the response. More than one means the calls were parallel. Set `ANTHROPIC_API_KEY` in your environment first.

```python
client = Anthropic()

tools = [
    {
        "name": "get_weather",
        "description": "Get the current weather in a given location",
        "input_schema": {
            "type": "object",
            "properties": {"location": {"type": "string"}},
            "required": ["location"],
        },
    },
    {
        "name": "get_time",
        "description": "Get the current time in a given timezone",
        "input_schema": {
            "type": "object",
            "properties": {"timezone": {"type": "string"}},
            "required": ["timezone"],
        },
    },
]

messages = [
    {
        "role": "user",
        "content": "What's the weather in SF and NYC, and what time is it there?",
    }
]

response = client.messages.create(
    model="claude-opus-5-6", max_tokens=1024, messages=messages, tools=tools
)

tool_uses = [block for block in response.content if block.type == "tool_use"]
print(len(tool_uses) > 1)
```

Two cities and two tools give `claude-opus-5-6` several independent lookups, so this request should trigger parallel calls. Print `tool.name` and `tool.input` for each item in `tool_uses` to see what was requested.